**Getting Claude Code to handle permission decisions: developer steps**

To have Claude Code make permission decisions for them, developers enable auto mode and then select it. Users of Desktop or the VS Code extension turn on the toggle in Settings -> Claude Code, and afterward pick the mode from a session's permission mode drop-down. From the command line, Shift+Tab cycles to the mode once it has been enabled. Anthropic's March 24, 2026 announcement gives this command for enabling it:

```
claude --enable-auto-mode
```